Docking stations across a bike-share network have stopped releasing bikes, and the firmware engineer fixing them needs a higher monthly Claude ceiling. A teammate's first draft passes the amount as a whole-dollar number and wraps the period in a list.

Claude Enterprise organizations set one member's cap through the Spend Limits API. The Python SDK call is:

```python
client = anthropic.Anthropic()

spend_limit = client.beta.organization.spend_limits.set(
    scope={"type": "user", "user_id": "user_01AbCdEfGh"},
    amount="500000",
    period="monthly",
)

print(f"id: {spend_limit.id}")
print(f"amount: {spend_limit.amount}")
```

`scope` names the member. `amount` is a string in minor units such as cents, so `"500000"` is 500,000 cents where the currency uses them. `period` is a single string here. The returned spend limit object carries `id` and `amount`. The Enterprise Admin API key needs `write:spend_limits`, and the earlier cap should be recorded beforehand for the rollback.